Felix automates scheduling for a coding bootcamp. His script sets up each Zoom class with students already sorted into named groups, and he expects those groups to start on their own when class begins. They don't. Pre-assigned breakout rooms are created through the REST call `POST /v2/users/{userId}/meetings`, with a `breakout_room` setting listing room names and participants, but the Zoom plugin's breakout rooms reference flags a limit as critical: "There is NO API to auto-open pre-assigned breakout rooms. The host MUST manually open rooms when the meeting starts." Felix's script can keep doing the sorting in advance, and the instructor hosting each class has to open the rooms by hand once the meeting is underway.